A film-archive cataloguer uses the `ant` CLI on a machine that has both a saved active profile and Google Cloud credentials. For one batch of descriptions, the developer wants requests to go through Google Cloud without deleting or switching the saved profile.

The CLI's settings for Claude Models on Google Cloud (Anthropic managed) allow this. They cover the project, the workspace ID and the location, and are supplied with the `--google-cloud-*` flags or the `ANTHROPIC_GOOGLE_CLOUD_*` variables. The CLI uses them as soon as any one is set, and it then gets its credential from Google Application Default Credentials.

In the CLI's credential order, these settings rank before the active profile, so they win here. They rank after the Workload Identity Federation environment variables, so a complete set of those takes priority. A single leftover Google Cloud variable is also enough to displace the active profile later.